Suppose a colleague sends you a Claude Code plugin install command. Look at the name after the `@`, which identifies the marketplace the plugin comes from. For most marketplaces there is one extra step before installing, which is adding the marketplace. The exception is Anthropic's official marketplace, because Claude Code sets it up automatically on your first interactive terminal session. Its `@` name is `claude-plugins-official`.